Getting data on Claude Code-assisted pull requests and commits to populate automatically as a team works takes a short setup. The organization first installs the Claude GitHub App, then turns on the GitHub Analytics toggle under Admin settings > Claude Code, and finally authenticates to its GitHub organization. These steps enable Claude Code contribution metrics, which Anthropic launched in beta on January 29, 2026.